**What fields should I match on to line up Claude Compliance API events with the logs in our SIEM?**

Join on the `Activity` records that the Compliance API's Activity Feed returns. Five fields serve as join keys against a SIEM (security information and event management system):

- `actor.user_id`
- `actor.email_address`
- `actor.ip_address`
- `actor.user_agent`
- `created_at`

The four `actor` fields describe who performed the activity and from which IP address and client, and `created_at` places it in time. For example, if your SIEM holds a log entry with an email address, a source IP, and a timestamp, compare those with `actor.email_address`, `actor.ip_address`, and `created_at` on the `Activity` records.